**`system.message` and subagent models**

A `system.message` event, which gives an agent system-level context in Claude Managed Agents (beta), lands on the session's primary thread only. For that reason the API's support check covers just the agent's primary model. The models that subagents use are not checked for mid-conversation system message support, so they have no bearing on whether the event passes this check.